The References part (Section 11) of a protocol made with Anthropic's clinical-trial-protocol skill, from the anthropics/healthcare repository, has six lettered categories, each with a target count. Category A holds 5-10 FDA guidance documents and B holds 10-20 similar clinical trials. Category C holds 5-10 device-specific references and applies only if the intervention is a device. Category D is background literature (10-20), E is intervention documentation (2-5) and F is regulatory references (5-10).